**Adding a target to a Claude Tag bundle from TypeScript**

Giving a Claude Tag bundle a new target takes a POST to /v1/organizations/claude_tag/bundles/{bundle_id}/targets, which produces a `BetaClaudeTagBundleTarget`. With the Anthropic TypeScript SDK you supply the ID of the bundle that will hold the target, plus an object of parameters. The beta method that does the work is `create` on `bundles.targets`:

```ts
client.beta.organization.claudeTag.bundles.targets.create(bundleID, { ...params })
```